The cloud recording guide for the Zoom Video SDK for Web, included in the partner-built Zoom plugin in anthropics/knowledge-work-plugins, states who may operate recording: "Only host/manager can control recording". Regular participants, it says, can only consent. The controls in question are starting, pausing, resuming and stopping a cloud recording, while a participant's part is to accept or decline when asked about individual recording.